Marco, a sales manager, notices that Claude quoted a message from `#pricing` even though nobody ever added Claude to that channel. He then wants Claude to take part in the discussion there and wonders whether it already can.

In Claude Tag, Claude's presence in Slack, finding a message is broader than acting somewhere. Claude works in channels it has been added to. Workspace search, the same search any Slack user has, can still find messages by keyword in public channels Claude isn't a member of. To have Claude participate in `#pricing` directly, Marco sends this inside that channel:

```
/invite @Claude
```

Two limits apply to search. It is unavailable in channels that include guests, and an admin can limit search to the channels Claude is in.